**How to store a Slack OAuth credential for a Claude Managed Agent in Ruby**

In Claude Managed Agents (beta namespace `client.beta` of the Ruby SDK), tokens for MCP servers go into a vault, a store of credentials that sessions attach by ID. These steps save an OAuth login for Slack's MCP server.

1. Create the vault. The response's `id` looks like `"vlt_01ABC..."`.

```ruby
vault = client.beta.vaults.create(
  display_name: "Alice",
  metadata: {external_user_id: "usr_abc123"}
)
```

2. Add the credential, passing `vault.id` as the leading positional argument.

```ruby
credential = client.beta.vaults.credentials.create(
  vault.id,
  display_name: "Alice's Slack",
  auth: {
    type: "mcp_oauth",
    mcp_server_url: "https://mcp.slack.com/mcp",
    access_token: "xoxp-...",
    expires_at: "2026-04-15T00:00:00Z",
    refresh: {
      token_endpoint: "https://slack.com/api/oauth.v2.access",
      client_id: "1234567890.0987654321",
      scope: "channels:read chat:write",
      refresh_token: "xoxe-1-...",
      token_endpoint_auth: {
        type: "client_secret_post",
        client_secret: "abc123..."
      }
    }
  }
)
```

3. Check the nesting, which runs three levels deep. At the top of `auth` sit `type` (set to `"mcp_oauth"`), `mcp_server_url`, `access_token`, the `expires_at` timestamp and `refresh`. Inside `refresh` are five keys: `token_endpoint`, `client_id`, `scope`, `refresh_token` and `token_endpoint_auth`. The client secret sits one level further down, in `token_endpoint_auth`, beside the type `"client_secret_post"`.

4. Keep both `vault.id` and `credential.id`. Sessions take the vault ID in `vault_ids`, and a later rotation of this credential through `client.beta.vaults.credentials.update` uses both IDs.